**Q: I applied the rule amendments from the Claude Code Migration Kit's stress test. If I paste the same prompt again, it picks up from disk instead of starting over, correct?**

Correct, provided round-1 artifacts exist under `migration/stress-test/`. In that case `prompts/03-stress-test.md` skips the settings check and the file selection and runs a re-round. That means another bakeoff, the two-translator comparison, on fresh files weighted toward the sections that just changed, since re-running the same files only proves the patch. The pilot of the production pipeline also runs against the amended rules. If the same section gets re-amended twice, the run stops early, because that needs your decision rather than a third wording. Otherwise it ends with the amendment queue, the adherence findings and the round-over-round delta.